**Q: We don't have Anaqua hooked up. Am I right that the ip-legal plugin still works, and I'd just maintain the portfolio myself?**

You're right. According to the cold-start-interview skill of the ip-legal plugin, in Anthropic's claude-for-legal repository, the plugin works without Anaqua, one of the IP management systems it supports. In that case your portfolio lives in `portfolio.yaml` and you update it by hand. The file's path is `~/.claude/plugins/config/claude-for-legal/ip-legal/portfolio.yaml`. What you gain by connecting Anaqua is automation: the connection lets the renewal-watcher pull the portfolio register automatically.